When the Claude for Government configuration never arrives at Claude Desktop on a device, the symptom is visible before anyone signs in: the screen has no **Sign in with your organization** option. The administrator starts in the management console and confirms delivery to that device. Next comes the diagnostic report in the Help menu, which shows what configuration the app loaded. After fixing the problem those checks reveal, the administrator fully quits the app and opens it again.